**Shorter silences from Claude Sonnet 5.5 without a quality cost**

More frequent updates and shorter worst-case silences are possible in long Claude Sonnet 5.5 tool-calling turns with no measurable change in how well the task is done. That result holds under two conditions: the effort level is `high`, and the model has been given a tool for sending the user messages. The technique behind it is a harness reminder. After several silent steps, the agent-loop code sends a turn-scoped system message (beta) asking the model to say briefly what it is doing and then continue.